**How do I get a plan first and the work second?**

Say an agent should outline a refactor before it carries the refactor out. On Claude Managed Agents (beta), your client arranges the order itself: start one session devoted only to planning, and afterward start another session that executes the resulting plan. For applications migrating from the Claude Agent SDK, this planning-then-running sequence is the substitute for the feature the SDK calls plan mode.